To reach the Zoom REST API through a specific region, a developer adds a two-letter code to the host name. Singapore is served at `https://api-sg.zoom.us/v2`, Saudi Arabia at `https://api-sa.zoom.us/v2`, India at `https://api-in.zoom.us/v2` and Canada at `https://api-ca.zoom.us/v2`. The United States uses `https://api-us.zoom.us/v2`, the United Kingdom `https://api-uk.zoom.us/v2`, the European Union `https://api-eu.zoom.us/v2` and Australia `https://api-au.zoom.us/v2`. These eight addresses appear as the regional base URLs in `build-zoom-rest-api-app`, a skill of the partner-built Zoom plugin in anthropics/knowledge-work-plugins.